**Procurement is asking which contract documents apply to Enterprise Frontier Safeguards. What do I send them?**

Point them to your company's agreement with Anthropic, because Enterprise Frontier Safeguards (EFS) is made available under that agreement. Examples of the terms involved are the Internal use only terms, the Commercial Terms of Service (https://www.anthropic.com/legal/commercial-terms), and the Service Specific Terms (https://www.anthropic.com/legal/service-specific-terms). Those three are examples, so have procurement check the agreement your company actually holds. Tell them about the product's status too: EFS is in beta.